**Pairing notes: an Argo CD operator adopts a new CA for a Claude Enterprise MCP tunnel**

Priya deploys her team's MCP tunnel for Claude Enterprise with Argo CD. The install had been working, and setup then added a new certificate authority (CA) to the tunnel. She paired with Tomás on the switch.

*Priya:* I see Helm and Docker Compose commands, but nothing for Argo CD.

*Tomás:* Argo CD follows the Helm instructions wherever it has none of its own. We work in the cluster, and we need OpenSSL 3.

```bash
kubectl -n mcp-tunnel get secret mcp-tunnel -o jsonpath='{.data.ca\.crt}' | base64 -d > ca.crt
kubectl -n mcp-tunnel get secret mcp-tunnel -o jsonpath='{.data.tls\.crt}' | base64 -d |
  openssl verify -no-CApath -no-CAstore -CAfile ca.crt &&
  kubectl -n mcp-tunnel rollout restart deployment/mcp-tunnel &&
  kubectl -n mcp-tunnel rollout status deployment/mcp-tunnel
```

*Priya:* My current directory already has a `ca.crt`.

*Tomás:* Move it, because the first line overwrites it. The rest pulls the server certificate, `tls.crt`, from the same Secret, checks it against the CA, and restarts the deployment. We go on only if we see `OK`. Without it, nobody revokes anything. An install with a different name would use that name in place of `mcp-tunnel`.

*Priya:* It printed `OK`. I printed the install's CA fingerprint, and our Owner says it matches the added CA. Can I try a tool call now?

*Tomás:* Not while any old pod remains. The equivalent wait on Docker Compose is for every added host to hold the new server certificate.

*Priya:* And once the test passes?

*Tomás:* The old CA gets revoked. An Owner also revokes each setup token we got for this install, under **Setup tokens**, skipping any already revoked. We delete any `tunnel-setup` Secret.